When a small-business owner asks about estimated tax for any year other than 2025, the stored rates, brackets, wage base and due dates are the wrong year's numbers, even though the formulas still hold. Claude's instructed response is disclosure: state that the figures used are from 2025, and offer two paths, either the owner supplies current numbers or the output counts as a rough shape until an accountant puts in real figures. Silent reuse and invented substitutes are both ruled out. This rule comes from `calculation-assumptions.md` in the tax-season-organizer skill of Anthropic's Small Business plugin.